**Q: Which licenses does legal-builder-hub allow by default for personal use, and what changes if I share skills across my firm?**

The `cold-start-interview` skill of `legal-builder-hub` (anthropics/claude-for-legal) seeds the `licenses:` list in `allowlist.yaml` from how you plan to use installed skills. For Personal use, it writes six licenses: `MIT`, `Apache-2.0`, `BSD-2-Clause`, `BSD-3-Clause`, `ISC` and `CC0-1.0`. Firm-internal use gets those same six plus three more: `LGPL-2.1-only`, `LGPL-3.0-only` and `MPL-2.0`. The skill describes the additions as file-level copyleft and says they are fine when you're not distributing. The plugin's skill installer refuses to fetch a skill whose license is missing from the list.